# Questions and answers: limits on ELA output in `k12-lesson-differentiation`

The `k12-lesson-differentiation` skill, published in Anthropic's GitHub repository anthropics/k12-teacher-skills, turns an existing lesson into tiered versions. Its English language arts (ELA) reference, `references/ela.md`, includes an ELA mapping that sets several limits on what Claude is to produce.

**Where does the mapping get written?**
It goes into `differentiation.json`. Step 5a does this, and it happens on every path through the skill.

**Does the mapping control how pages look?**
No. Apart from being written to that file, the mapping determines content and which page that content appears on. Layout is never its job.

**How long can the teacher document be?**
The teacher document, which is the differentiation plan, has a ceiling of 3 pages. It is a single plan that covers all levels.

**How long can the student materials be?**
Each one is capped at 2 pages. There are three of them, identified as `worksheet_group_a`, `worksheet_group_b` and `worksheet_group_c`, and they contain no teacher notes, look-fors or rationale.

**Can Claude reuse the wording of the teacher's original lesson?**
The lesson's student-facing text cannot be reused word for word. Under the label "Copyright", the reference says: "do NOT reproduce the source lesson's student-facing text verbatim — rewrite as original content." The source lesson is the one being differentiated, whether it came up earlier in the conversation, was uploaded as a file or was fetched from a URL.